Optimistic, balanced and conservative: an Asana engineering team gets three estimates of how long its cycle will take to complete. What goes into that cycle is a human decision, made from an unplanned board that agents fill with tickets drawn from customer feedback and from the team's Slack feedback channel. Either a human or a coding agent can be given any ticket. Anthropic described this workflow on September 29, 2026 as part of Command by Asana, the company's product for managing large engineering teams.